**Was this customer ever marked? Send the attestation beta**

Suppose a colleague believes that a customer was marked as eligible for Enterprise Frontier Safeguards (EFS), but the user profile you fetched from the Claude API lists no attestations. That result is inconclusive when the request carried no attestation beta, because the list might be blank whether or not a mark exists. Fetch the profile again with `platform-efs-attestation-2026-11-05` and inspect `policy_attestations`. Java and PHP developers look for `policyAttestations`, while C# and Go developers look for `PolicyAttestations`.